A pull request comment headed `## Code review` that reads "No issues found. Checked for bugs and CLAUDE.md compliance." reports an automated review that came back clean. CLAUDE.md files are a repository's guideline files, and the review audits changes against them. Claude is instructed to leave that comment only when the review turned up no issues and the run included the `--comment` argument:

```bash
/code-review --comment
```

The instruction comes from `/code-review`, the command of the code-review plugin in the GitHub repository anthropics/claude-plugins-official.